The Claude Agent SDK and Claude Managed Agents (beta, header `managed-agents-2026-04-01`) are built around the same three concepts: agents, tools, and sessions. What separates them is where the agent runs. With the Agent SDK, the work happens in a process that you operate yourself. With Managed Agents, it happens in Anthropic's infrastructure. A developer moving from the SDK to Managed Agents spends most of the effort mapping each SDK configuration object to its equivalent on the API side.